Making sign-in mandatory for Claude Code takes a settings file on each developer's computer, and any machine with that file loses Claude Desktop, because the file stops it there. The file is needed because the Enterprise Admin Console, which gained beta support for Claude Code on November 20, 2026, has no way to require developers to sign in from Claude Code.